Two teammates at a logistics firm are building similar servers, one in TypeScript and one in Python. Both ask users to fill in a form during a tool call, and both want to know what their library does with the reply before their own code sees it.

They are using MCP (Model Context Protocol) elicitation, and the `build-mcp-server` skill in Anthropic's `mcp-server-dev` plugin describes each library. The TypeScript SDK's `server.elicitInput()` automatically validates `accept` responses, the ones where the user submitted the form, against the requested schema using Ajv. In Python, fastmcp's `ctx.elicit()` returns a typed discriminated union: `AcceptedElicitation[T] | DeclinedElicitation | CancelledElicitation`. Its three members match the three possible actions: `accept`, `decline` for an explicit no, and `cancel` for a dismissed form. Each teammate still checks the action before using any submitted data.